An operations analyst, Dele, looks at his company's telemetry from Claude Desktop on 3P and wants each record tied to the signed-in colleague's account. Staff also grumble about typing their names into conversations.

The boolean key `endUserAttribution` ("End-user attribution", since version 1.25927.0) addresses both. Turned on, it does three things: it displays the signed-in user's identity in the app, adds that identity to Claude's system prompt, and sends it to the organization's OpenTelemetry collector as `enduser.id`. The identity is taken from the user's sign-in. When sign-in supplies none, the OS login name is used instead.

Dele should check `otlpResourceAttributes` first, because a static `enduser.id` placed there takes priority in telemetry and would appear in place of the individual identity.